# Code Review: A Python Helper That Audits Claude Platform Workspaces

This pull request adds a Python helper that checks a team's own records of its Claude Platform workspaces, the containers that organize API usage inside an organization. The revised code follows. Its record fields belong to the team's inventory and are not API fields.

```python
DEFAULT_LIMIT = 1000

def looks_like_workspace_id(value):
    return value.startswith("wrkspc_")

def slots_left(records):
    counted = [r for r in records if not r["archived"] and not r["is_default"]]
    return DEFAULT_LIMIT - len(counted)
```

**ID check.** The first draft assumed that the default workspace has no ID. It has one, with the same `wrkspc_` prefix as any other workspace ID, such as `wrkspc_01JwQvzr7rXLA5AGx3HKfFUJ`. API responses carry it in the `anthropic-workspace-id` response header, and it fills the `scope` field of a Developer API key scoped to the default workspace. One prefix check therefore covers every workspace.

**Slot count.** Counting every record understated the remaining room. The cap of 1,000 workspaces per organization excludes archived workspaces and the default workspace. That number is only a default, so make the constant configurable in case the account team grants more. A creation attempt at the cap gets a `400` error reading `Workspace limit reached`, and the calling job should report that message.

**Filling the inventory.** The loader that feeds this helper calls List Workspaces, which omits the default workspace unless the request passes `include_default=true`. Add that parameter if the audit should show it. Get Workspace accepts the default workspace's ID for a direct lookup.

**Naming cleanup.** The follow-up step that standardizes names has to skip the default workspace. Update Workspace accepts its ID but rejects a new name for it.